Read-only mode and `ignore_changes` are the two controls for Claude Tag changes made outside Terraform, in claude.ai or Slack (beta API, Claude Enterprise organizations only). Claude Tag read-only mode, turned on by an organization owner, stops most of those changes and doesn't block the Terraform provider. `ignore_changes` keeps outside changes to a chosen setting:

```hcl
lifecycle {
  ignore_changes = [settings.instructions]
}
```

It does nothing on the first apply, which still clears a setting that you leave out.